**What does `SLASH_COMMAND_TOOL_CHAR_BUDGET` do? Does it limit how long my slash commands can be?**

The name is misleading: it's a legacy name that Claude Code keeps for backwards compatibility. The variable actually overrides the character budget for the skill metadata shown to the Skill tool.

With no override, the budget is dynamic. It scales at 1% of the context window and falls back to 8,000 characters. To choose a budget yourself, set the variable before launching; 16000 here is only an example value:

```bash
export SLASH_COMMAND_TOOL_CHAR_BUDGET=16000
claude
```

It can also go under the `env` key in `~/.claude/settings.json` so that it applies each time `claude` runs.